The date `2026-10-21` in a curl command that lists local sessions through the Claude Compliance API is a version value, not a filter on when sessions happened. Time filters for `GET /v1/compliance/apps/sessions/local` belong to the `created_at` and `updated_at` query parameters, which take RFC 3339 timestamps with a UTC offset. The version date goes in a request header, written in the example call as:

```bash
-H 'anthropic-version: 2026-10-21'
```

That header is called `anthropic-version`.